**Our AWS footprint is outside the US. Can I follow the Claude apps gateway walkthrough and only change `AWS_REGION`?**

Changing the region variable alone isn't sufficient. The AWS walkthrough for Claude apps gateway assumes a US region in which Amazon Bedrock serves the Claude models you need. It depends on the gateway's built-in model catalog, which resolves to `us.anthropic.*` inference profiles, and the example IAM policy grants ARNs of that form:

```
arn:aws:bedrock:${AWS_REGION}:${ACCOUNT_ID}:inference-profile/us.anthropic.*
```

A non-US region takes two further edits. First, add a `models:` block that lists the inference-profile IDs for your geography. Second, change the ARN prefix in the IAM policy so that it matches those IDs.